To see everything the Claude API returned in one JSON string, undocumented properties included, a Go application doesn't have to read properties one at a time. The Anthropic Go SDK has a single call on the response struct for the complete response. On a `message` obtained from `client.Messages.New()`, that call is `message.RawJSON()`.

```go
message, err := client.Messages.New(context.TODO(), params) // anthropic.MessageNewParams
if err != nil {
	panic(err.Error())
}
fmt.Println(message.RawJSON())
```